An office manager has been asked to arrange a team outing during a sales conference. He knows the city and the one free evening, and a colleague has suggested something with jazz. He needs a way to look for events using those three pieces of information.

Fever Event Discovery, a plugin in the Claude marketplace, covers this kind of search. According to its listing, it searches events by city, date, location, or keyword. The conference city, the free evening and the word "jazz" correspond to three of those four search options: city, date and keyword. The fourth, location, is there if he wants to search around a particular place.

The listing says the search spans concerts, shows, festivals, immersive experiences, and more, so the manager is not limited to one type of event. He gets the plugin through the "Add to Claude" link on its marketplace page.